**I inherited a Claude integration whose prompts and tests were all written with no thinking. Is it reasonable to leave thinking off for now?**

Yes, for now. Running code that was built and tested with no thinking is a recognized reason to turn thinking off on the Messages API, and it holds until you can test that code again. Treat it as temporary and schedule the retest. In the meantime, set `thinking.type` to the value that your model accepts: `"disabled"` on Claude Haiku 5.5 or Claude Opus 5, `"between_tools"` on Claude Sonnet 5.5, each at `high` effort or lower. Keep in mind that many models don't offer the option. Claude Sonnet 5.6 always thinks, so this integration's thinking-off setting won't carry over to it.